Clearing cache and cookies for claude.ai and signing out and in again to the Claude account are two browser-and-account fixes for a failed installation or sign-in of Claude in Chrome. Plan status matters as well, since the extension needs an active Pro, Max, Ultra, Team, or Enterprise subscription. For anyone on Team or Enterprise, the organization's admin can confirm whether the extension has been enabled for them.